**From a sparse request to a read-aloud lesson**

Teachers do not always give every detail when they request a lesson. The GitHub repository anthropics/k12-teacher-skills addresses this in `references/ela.md`, the English language arts (ELA) pedagogy file that the `k12-lesson-plan-creation` skill loads for ELA requests. That skill is included with Claude for Teachers.

The file limits what Claude asks about. Grade level has top priority when it is missing. Topic or text comes second, the lesson type for K–2 third (when the standard leaves it unclear), and state last (when it cannot be inferred). Claude infers the rest and applies defaults without announcing them. Lessons run 45–60 minutes, with 45 minutes allowed for K–2. They use universal access design, and they follow CCSS standards unless a state has been detected, in which case that state's framework takes over.

An unspecified anchor text, the text the lesson is built on, is a gap Claude can fill itself. It is told to pick one fitting the grade and standard, drawing on training knowledge or on the lesson-materials call of the Learning Commons Knowledge Graph connector, and to label the pick [suggested] in Section 1.

In a K–2 Comprehension via Read-Aloud lesson, that text drives the typical arc. After a 5-minute Phonics Warm-Up, the teacher reads the text aloud and pauses at planned points for oral text-dependent questions. Text-Dependent Discussion follows as an oral think-pair-share where every student responds, progressing from general understanding through key details and vocabulary to simple inference. The class then studies 2 Tier 2 vocabulary words with definition, context and examples, and co-constructs a response using them in Shared Writing. The Exit Ticket is one comprehension question, either oral or simply written.